**Which limit does a plugin version download use up?**

Picture a Claude Enterprise job that walks through every plugin and downloads each version's files, authenticating with a Compliance Access Key. It would be natural to assume the traffic draws on the Compliance API's rate limits, because the key comes from that API. It doesn't. The Plugins API is part of the Admin API, and read calls to it from a Compliance Access Key count toward the Admin API's rate limits.